# Decision guide: whom to contact when you use Claude through AWS

The right support contact for Claude on AWS depends on two things: how your organization uses Claude, and what the question is about.

**Do you use Claude in Amazon Bedrock?**

Customer support inquiries go to AWS. Two routes are available:

- Contact AWS Support.
- Reach out to your AWS account manager.

If you would like help from a community instead, visit AWS re:Post, which is the place for community-based support for Claude in Amazon Bedrock.

**Do you use Claude via AWS AI Factories?**

Here the contact is split between two companies, so decide first which kind of question you have:

- A service issue belongs with AWS Support or with your AWS account team.
- A question about your Anthropic agreement belongs with your Anthropic account team.

**Summary table**

| How you use Claude | What you need | Where to go |
|---|---|---|
| Amazon Bedrock | Customer support | AWS Support or your AWS account manager |
| Amazon Bedrock | Community-based support | AWS re:Post |
| AWS AI Factories | Help with a service issue | AWS Support or your AWS account team |
| AWS AI Factories | An answer about your Anthropic agreement | Your Anthropic account team |

AWS Support appears in the table for both Amazon Bedrock and AWS AI Factories. Of the four rows, only the last leads to Anthropic. An AWS AI Factories customer with both a service problem and a question about the Anthropic agreement therefore has two conversations to start, one on the AWS side and one with the Anthropic account team.